**Q: I'm saving sample Claude API responses as test fixtures, and right now I collect each field by hand with `Raw()`. Surely the Anthropic Go SDK can give me everything in one go?**

It can: call `RawJSON()` on the response struct, and you receive the complete response as a raw JSON string.

```go
message, err := client.Messages.New(context.TODO(), anthropic.MessageNewParams{
	MaxTokens: 1024,
	Messages: []anthropic.MessageParam{
		anthropic.NewUserMessage(anthropic.NewTextBlock("Name three prime numbers.")),
	},
	Model: anthropic.ModelClaudeOpus5_6,
})
if err != nil {
	panic(err.Error())
}
fmt.Println(message.RawJSON())
```

The per-property calls remain useful when a single value is enough. `message.JSON.ID.Raw()` reads one property that the struct defines, while `message.JSON.ExtraFields["my_field"].Raw()` reads one that it doesn't.